**Hybrid search**

Hybrid search is a retrieval strategy for RAG (retrieval-augmented generation) pipelines, taught in Claude Academy's course "Building with the Claude API". It sends the user's question to two searches that run in parallel. One is semantic search, which looks for related meaning, and the other is lexical search, which looks for exact terms. The two result sets are then merged, and the combination gives better accuracy than semantic search alone.